"Memory & context management with Claude Sonnet 4.6" is a Claude Cookbook notebook by Alex Notov, published on May 22, 2025. It targets AI agents that operate over several sessions or carry out long tasks, and it names two difficulties such agents face. First, patterns learned in one conversation are gone in the next. Second, the context window fills up as an interaction continues. The notebook answers the first difficulty with Claude's memory tool (`memory_20250818`) and the second with context editing, a feature that automatically manages what stays in the context.